**Q: I figured Zoom's `user_profile` scope is how you let an app change someone's profile picture. Isn't it?**

No, `user_profile` is a viewing scope. The Zoom plugin for Claude in anthropics/knowledge-work-plugins has a reference of Zoom's classic OAuth scopes, and it describes `user_profile` as "View your profile information". Five APIs are associated with it:

1. Get a user
2. Get a user's token
3. Get user permissions
4. List user schedulers
5. List user assistants

Nothing in that list uploads or removes a picture. Upload a user's profile picture and Delete a user's profile picture are listed under `user:write` and `user:write:admin`, and also under `user:master`, which concerns a sub account's user information.